**How many tools does the Ashby plugin give Claude, and which ones handle general lookups?**

The Ashby listing in the Claude marketplace shows 16 tools, a tool being a named operation Claude can call during a conversation. Four of them deal with records in general: `describe_object_fields`, `filter_records`, `search_records_by_name` and `get_record_details`. A fifth, `search_product_docs`, is named for searching product documentation instead of recruiting records. The other eleven are split between seven retrieval tools for candidates, interviews, pipelines, tasks and feedback, such as `get_candidate`, and four tools that take action, such as `create_candidate`. The listing gives the tool names without parameters or descriptions.